# How to Run a Sprint with the Jira Agile API

These steps use endpoints documented in the Jira API reference of the jira-api skill, part of Anthropic's claude-tag-plugins repository. All of them sit under `/rest/agile/1.0/` on a Jira Cloud site.

**1. Find the board.** `GET /rest/agile/1.0/board` lists boards and can be narrowed by `projectKeyOrId`, `name` and `type`, where the type is `scrum`, `kanban` or `simple`. To see how a board is set up, call `GET /rest/agile/1.0/board/{id}/configuration`, which returns the column mapping, estimation field, swimlanes and filter.

**2. Check existing sprints.** `GET /rest/agile/1.0/board/{id}/sprint` takes a `state` parameter of `active`, `future` or `closed`.

**3. Create the sprint.** Send `POST /rest/agile/1.0/sprint` with `originBoardId`, `name`, `startDate`, `endDate` and `goal` in the body.

**4. Fill it.** Move issues in with `POST /rest/agile/1.0/sprint/{id}/issue`. One request carries at most 50 issues, so a larger set needs several calls.

```json
{"issues":["PROJ-1","PROJ-2"]}
```

**5. Estimate and order.** Story points are set with `PUT /rest/agile/1.0/issue/{idOrKey}/estimation`, using a `boardId` parameter and a body such as `{"value":"5"}`. A `GET` on the same path reads the estimate. To place `PROJ-2` ahead of `PROJ-1`, send this body to `PUT /rest/agile/1.0/issue/rank`:

```json
{"issues":["PROJ-2"],"rankBeforeIssue":"PROJ-1"}
```

**6. Change the sprint's state.** `PUT /rest/agile/1.0/sprint/{id}` accepts `state` as `active` or `closed`, together with `name`, `startDate`, `endDate` and `goal`.

**7. Return unwanted work.** Issues go back to the backlog, which holds issues not in a sprint, through `POST /rest/agile/1.0/backlog/issue` with an `issues` list.